**Building the turn that reports a finished export job**

An export job started through an async tool has finished, and your code also wants to add a note for Claude. If the conversation runs on a Claude Messages API message thread (beta, `message-threads-2026-08-12`), order matters twice. The job's result goes in the very first message you send, and inside that message it precedes the note. Wrap the send in error handling too, since a recently used thread can still answer with a 404 whose `error.details.error_code` is `thread_not_found`. The job's output is called a late result, and the request carrying it is the continue request, marked `"type": "continue"` in `thread`.